**Hosted `marketplace.json` URL (Claude Code)**

A hosted `marketplace.json` URL is one way to publish a Claude Code plugin marketplace: the catalog file is served from a web address, and users pass that address to the add command in a Claude Code session.

```text
/plugin marketplace add https://plugins.example.com/marketplace.json
```

The requirement on the user's side is HTTPS access to the URL. Fetching the catalog itself does not require `git`.